**Q: I'm building a dashboard on the TypeScript Agent SDK. When someone runs `/usage`, do I have to parse the printed text, or can I get it as data?**

A: You can get it as data. In `@anthropic-ai/claude-agent-sdk`, the `SDKAssistantMessage` that delivers a `/usage` result carries a `usage_report` field, which is the structured form of the report. Its type is `SDKUsageReport`, with two top-level fields: `session` for Claude Code's running totals and `rate_limits` for the plan's usage.

```typescript
import type { SDKUsageReport } from "@anthropic-ai/claude-agent-sdk";
```

The type is exported by Agent SDK v0.3.273 and later, so check your installed version if that import fails. `SDKUsageReport` is also experimental, which means its shape may change between releases.